The `cease-desist` skill in Anthropic's `ip-legal` plugin (repository `anthropics/claude-for-legal`) declares the argument hint `<--send | --receive> [context, counterparty, or path to incoming letter]`. The flag picks the mode, and the optional remainder supplies details. When neither flag is present, the skill tells Claude to ask a single time whether the user is sending a cease-and-desist (asserting) or triaging one received (defending), and then to dispatch to the matching mode.

```
/ip-legal:cease-desist --receive ~/Downloads/incoming-cd-acme.pdf
/ip-legal:cease-desist
```